`/claude-api hillclimb`, the Claude API skill's search command in Claude Code, gives a trustworthy answer when two settings are in place. First, hold out an evaluation split that the search never reads. Adoption is judged on that split, which catches changes fitting only the tasks the search saw. Second, repeat the baseline before the first change. Identical runs differed by several tasks in Anthropic's measurements, so the repeats supply a noise bar for the adoption gate, where a change is kept or rejected.